**Q: New to this. Where do I put our request list and summary template so Claude keeps using them for the whole deal?**

Give Claude Cowork a working folder:

1. Put the diligence request list and your summary template together in one folder on your machine, for example `diligence-request-list.docx` and `diligence-summary-template.docx` in `Deals / Project-Silvern`.
2. In the Claude desktop app, choose **Add folder** and select it.
3. Save it as a project.

Saving as a project keeps your request list, instructions, and memory attached as new documents land in the data room. The deal documents themselves don't need to be in this folder. Claude reads them from the connected data room and writes the index and summary back to the folder.